**Q: I know Zoho Books well and want to check the mechanics. Which calls does cash-flow-snapshot use for cash, receivables and payables?**

The cash-flow-snapshot skill in Anthropic's small-business plugin assigns Zoho Books calls to four kinds of data.

- Cash comes from `list_bank_accounts`, with `current_balance` summed across active accounts.
- Accounts receivable (AR) comes from `list_invoices` with `status=unpaid`, using each invoice's `due_date`. Setting `response_option=1` gives the summed balance.
- Accounts payable (AP) comes from open `list_purchase_orders` plus `list_expenses` with `status=unbilled`.
- The organisation record comes from `get_organization`.

Payables are assembled from purchase orders and unbilled expenses, and the skill notes that Zoho Books offers it no bill object.